`claude plugin eval` needs Claude Code v2.1.269 or later and something to test: either a plugin directory with a `plugin.json` or `.claude-plugin/plugin.json` manifest, or a skills-directory plugin. The first command below prints the installed Claude Code version, and the second upgrades it.

```bash
claude --version
claude update
```